**Why a short thinking summary can come with a large output charge**

The reasoning text that the Claude API returns with `"display": "summarized"` on Claude Sonnet 5.5 is a condensed version, so its length does not show what the thinking cost. Charges apply to the complete reasoning, and those thinking tokens are priced as output tokens. To see the total for a request, reasoning and final answer together, read the usage field on the response object in the Python SDK:

```python
response.usage.output_tokens
```